With several environments in one self-hosted Claude Managed Agents installation on Kubernetes, ending sandboxes for a restore is a job you do once per namespace. Before swapping databases, replace `cma` below with each environment's namespace in turn:

```bash
kubectl -n cma scale deployment cma-dispatcher --replicas=0
kubectl -n cma wait --for=delete pod -l anthropic.com/role=dispatcher \
  --field-selector=status.phase=Running --timeout=2m
kubectl -n cma delete pod -l anthropic.com/role=sandbox
```

Sandbox pods are deleted last. The first two lines stop the component that manages them, the dispatcher, and wait up to two minutes for `cma-dispatcher` to finish shutting down.